**Q: I'm writing a mod for Claude Code that calls `$.ui.notify`. Can a hook react to those notifications, and what title will it see?**

It can. When a mod raises a notification with `$.ui.notify`, Claude Code fires the `Notification` hook event with the type `plugin_notification`. Put that value in the `matcher` field to make the hook's shell command run only for notifications from mods:

```json
"matcher": "plugin_notification"
```

The `title` the hook gets is the mod's name, unless the mod set a title of its own. Note the spelling: the matcher says `plugin`, although mods are what raise these notifications. A hook with an empty matcher also receives them, together with every other notification type.